**Using the user's inference token as the collector credential**

Claude Desktop on third-party (3P) can authenticate to a telemetry collector with the bearer token that the user already has for inference. The collector receives that user's own token, and the option is appropriate only when the organization runs the collector itself. To turn it on, give the `otlpAuthMode` key the value `inference-credential`. The alternative for sending a credential is `otlpHeadersHelper`, which points to a script that prints the headers.